**Tool search fields and LLM gateways in Claude Code**

Tool search fields are the `defer_loading` tool fields and `tool_reference` blocks that Claude Code sends by default, along with the `anthropic-beta` header that enables them. If `ANTHROPIC_BASE_URL` points at an LLM gateway and every model fails with "There's an issue with the selected model", check that both the gateway and its upstream accept these fields. Before v2.1.304, tool search was off behind a gateway unless you turned it on with `ENABLE_TOOL_SEARCH`.